# Everyone or One Person: Comparing Targets in the Zoom Video SDK for Web

The Zoom Video SDK for Web does not express "all participants" versus "one participant" the same way in every feature. This comparison draws on the Zoom plugin's reference in `anthropics/knowledge-work-plugins`, where `client` is created by `ZoomVideo.createClient()`.

| Feature | Object | Everyone | One participant |
|---|---|---|---|
| File sharing | `client.getChatClient()` | `chatClient.sendFile(file, 0)` | `chatClient.sendFile(file, userId)` |
| Muting | `client.getMediaStream()` | `stream.muteAllAudio()` | `stream.muteAudio(userId)`, `stream.unmuteAudio(userId)` |

File sharing keeps a single method and changes an argument: a receiverId of `0` means everyone. Muting uses a separate method name for the whole group.

Three participant-management calls on the main client each name a specific user. `client.removeUser(userId)` takes someone out of the session and is limited to the host. `client.makeHost(userId)` hands over the host role. `client.makeManager(userId)` promotes a participant to co-host.

The command channel, which carries custom messages such as emoji reactions, is shown in the reference with a message argument and no user ID. The sender serialises an object to a JSON string:

```javascript
const commandClient = client.getCommandClient();
const reaction = { type: 'reaction', emoji: '👍' };
await commandClient.send(JSON.stringify(reaction));
```

On the receiving side, the `command-channel-message` event on the main client delivers a payload with `text` and `senderName`. The example wraps `JSON.parse(payload.text)` in try/catch, logs anything that fails to parse as a non-JSON message, and treats the data as a reaction only when its `type` equals `'reaction'`.